# Troubleshooting: a Cowork project thread seems to be waiting

These entries cover Cowork projects in Claude Desktop where the organization deploys the app with its own model provider and has turned on the project coordinator, so that work runs in threads alongside the project's chat.

**The thread no longer reacts to its pull request.**
With the GitHub connector set up, a thread can follow pull requests that it opened. If you pressed **Stop** in the thread, news of them is held until you or the project's chat writes there again. If you pressed **Stop** in the project's chat, every thread that began with a message of yours is held the same way. If you deleted a message in the thread, only a message that you write there yourself ends the wait. The pull requests remain followed throughout, until you ask Claude to stop.

**The thread needs approval.**
Look at the thread's card in the project. It says what Claude wants to do, and you can answer on the card. A few requests open the task first, because only the task's own card shows everything that you would allow. One example is a request for an artifact that can use your connectors without asking.

**A card in the chat mentions a spend limit.**
You have reached a limit that your organization set in its Claude apps gateway. Use the notice above the message box to ask for more.

**The thread never got a message from the project's chat.**
This can happen if you paused the project just as Claude in the project's chat was writing to the thread. After you choose **Resume**, Claude learns that its message didn't arrive and can send it again.